A developer at a tutoring company built a PHP chat feature on Claude and stitched each student's conversation together with his own code. He heard that the API had gained something for this and wanted to try it from PHP.

The feature to look at is message threads. The Anthropic PHP SDK added support for message threads in version 0.43.0 (2026-08-20), as a beta, so he needs that release or a later one and should treat the feature as beta.

Two more changes arrived in 0.43.0. Beta message responses gained `input_transformations`, and the SDK switched its default to the `user-profiles-2026-08-18` beta. The new default matters if his app calls user profiles, because upgrading changes which beta version the SDK uses when he specifies none.